**If Claude writes `child_process.exec()`, what does Security Guidance recommend using?**

It points to `execFileNoThrow()`. One of the example warnings given in the Claude marketplace listing for the Security Guidance plugin suggests using `execFileNoThrow()` instead of `child_process.exec()`, and the stated reason is to prevent shell injection. Unsafe `child_process.exec()` calls are among the eight major vulnerability categories that the listing says the plugin detects. The suggestion illustrates the specific remediation advice that comes with the plugin's warnings, which appear before Claude's edit proceeds and are shown once per session.